**How do I block Claude Code from calling GitLab's API during `/ship`?**

Add the host's name, without a port, to the `sandbox.network.deniedDomains` setting. This stops the web API calls that Claude Code makes for `/ship` and `/steward`, its commands for getting a pull request ready to merge, and it works the same way for GitLab, Bitbucket, and Azure DevOps.

Two consequences matter before you do it. First, the entry also stops `/ship`'s own commit and push, so you lose more than the API calls. Second, it doesn't cut off all traffic to the host, because git commands that Claude Code runs itself still contact it.